For months, a fitness app company has fast-tracked any Claude instruction folder written by its own engineers, skimming the main file and merging. Only vendor folders get a close look. Now a staff engineer submits one that generates workout plans, with three linked markdown files and a Python script.

These folders are Agent Skills, and the enterprise review checklist for them makes no such exception. It applies before deploying any Skill, whether a third party or an internal contributor wrote it.

Step one is to read all Skill directory content: `SKILL.md`, every markdown file that it references, and any bundled scripts or resources. Skimming the main file would miss four files here. Step two is to verify that script behavior matches the stated purpose, by running the Python script in a sandboxed environment and confirming that its outputs align with the Skill's description.